**Q: We'll probably have a few missing baseline covariates and some people leaving early. What does Anthropic's protocol skill tell me to do about both, and what goes in the report?**

For missing covariates, the clinical-trial-protocol skill in anthropics/life-sciences offers complete case analysis if only a few are missing, or multiple imputation. For dropouts, it has you compare time to discontinuation using KM (Kaplan-Meier) methods and the log-rank test, tabulate the reasons people left, and assess whether differential dropout suggests that missingness is informative. The reporting should describe the missingness patterns, give the number and percentage missing as n (%), break down reasons by arm, present the sensitivity analysis results, and state the impact on the conclusions.